**New to Claude here. Who decides how long Claude Opus 4.8 reasons about a problem, me or the model?**

The model decides, and you influence it. Claude Opus 4.8 uses adaptive thinking, in which the model itself chooses how much to think. Your control is the effort parameter, which steers that choice. On the Claude API, effort defaults to `high` for Claude Opus 4.8, so that level applies when you don't set one.

Older examples may show a setting named `budget_tokens`. That is extended thinking, a manual mode found on earlier Claude models. It is a different mode from the adaptive thinking listed for Claude Opus 4.8. Default effort also varies by model: Claude Opus 5.6, for instance, defaults to `medium`.